**Key outputs of nf-core rnaseq**

The nf-core rnaseq pipeline, used for gene expression analysis of RNA-seq data, has two key output files according to the nextflow-development skill in Anthropic's knowledge-work-plugins repository (bio-research plugin). The first holds gene counts and the second holds TPM (transcripts per million) values. Both sit in the `star_salmon` folder of the results directory.

```
results/star_salmon/salmon.merged.gene_counts.tsv
results/star_salmon/salmon.merged.gene_tpm.tsv
```